Marisol, the Owner of her nonprofit's Claude organization, has board approval for up to $1,800 a month for Claude's work in Slack and wants that exact figure enforced.

The launch step of setup for Claude Tag (Claude in Slack channels, on Team and Enterprise plans) includes a monthly spend limit picker. It offers `$500`, `$1,000`, `$2,500`, `$5,000`, **Unlimited** and **Custom**. **Custom** accepts a US-dollar amount up to `$1,000,000`, so Marisol picks it and enters her figure. She has to change the selection, because `$2,500` comes preselected unless the organization already has a Claude Tag spend limit.

The picker may be missing. If her setup included the **Buy usage credits** step, the launch step doesn't show one. In that case she launches first and then sets the limit at `claude.ai/admin-settings/usage/claude-tag`.